Finding dangerous combinations among a program's config-file and CLI options is a task separate from hunting for bugs, and the Claude Security plugin for Claude Code gives it a stage of its own. That stage treats any single vulnerability noticed along the way as incidental and keeps its attention on how runtime options combine. Within the pipeline of the plugin's attack-surface-analysis skill, it sits at stage 3 and is called the Configuration Interaction Audit.